User notes and task progress are two of the memory types in Anthropic's guide "Building always-on agents." User notes hold what the agent has learned about the user, such as their role, preferences, or corrections they've given; they can begin as one file and move to several small files as they grow. Task progress means one file per ongoing task, covering what's been done and what's left. For progress files, and for notes once they are split, each run (one period of work) loads only an index at the start, and the agent pulls individual files into context when it needs details.